`performance-insights` is a skill of the merchant agent in Anthropic's GitHub repository anthropics/commerce-agents, stored at merchant-agent/skills/performance-insights/SKILL.md. The merchant agent is the agent a business's staff use to run the back office. The skill explains performance beyond the snapshot: why a metric moved, which segment drove it, pace against a comparable, progress against stated goals, and breakdowns of sales, traffic, conversion or their equivalents. Its description says it is "Not needed when the snapshot's headline figures and prior-period change answer the question."